**Questions and answers: short pays and disputes in the ap-processor skill**

*What is a short pay?*
It is a partial payment: the business owner wants to pay only part of a vendor's bill. The ap-processor skill in Anthropic's Small Business plugin has specific instructions for this case.

*What does Claude record?*
It is told to record two figures, the amount being paid and the amount held.

*How does the vendor find out?*
Claude is to draft a note to the vendor that explains the short pay and cites the invoice number and the specific line. Before writing, it is to read the shared voice profile at `../../../shared/voice-profile.md`. The note is then held for approval.

*What happens to the unpaid remainder?*
The disputed balance stays visible in aging, the view of unpaid bills by how long they have been outstanding. The stated purpose is that it "does not quietly age into a collections call."

*Do disputed bills enter a proposed payment run?*
Bills in active dispute are excluded automatically. So are bills with unresolved exceptions, bills with a low-confidence total, and anything already paid by card through Ramp or Expensify. Claude must say what was excluded and give the reason, since a bill dropped without comment turns into a late bill.

*Who sends the money?*
The owner does, in their bank or ledger. The skill stages and proposes, and it is instructed never to initiate a payment, even where a connector technically allows it.